**Before an agentic coding tool is any use on our old codebase, we'll have to spend ages mapping it out and configuring everything by hand, right?**

Not according to Anthropic's Code Modernization Playbook. It holds that an effective agentic coding tool understands and navigates a complex codebase without extensive manual setup. The term it uses is deep codebase awareness: the tool automatically understands the project's structure, its dependencies and its architectural patterns, and uses that understanding when running tasks that span many files. The benefit the playbook names is consistency, since a tool with this awareness can make changes that line up across the entire codebase. The playbook lists this as one of the capabilities to check when choosing a solution.